**Why there is no input schema to write for file editing**

A developer giving Claude the ability to view and modify text files through the Messages API does not describe inputs such as `command`, `path`, `old_str` or `new_str`. Claude's model already contains that schema, and developers have no way to alter it. This sets the tool apart from others, where an input schema is supplied with the definition. The text editor tool, named `str_replace_based_edit_tool`, is therefore called a schema-less tool.